**Plural and singular team paths in Zoom Revenue Accelerator**

Of the 18 operations in the Teams tag of the Zoom Revenue Accelerator API, 16 use the singular `/zra/team` path. The remaining two use a plural path, and both list account teams:

```
GET /zra/teams   ListTeams
GET /iq/teams    ListAccountTeamsDeprecated
```

The `/iq/teams` version is the older one and the tag's sole deprecated operation. According to the Zoom plugin's reference in anthropics/knowledge-work-plugins, the current way to list account teams is therefore `GET /zra/teams`, operation ID `ListTeams`.